**A small file started and finished downloading within one browser call. Do I send both `download_started` and `download_completed`?**

Send only `download_completed`. The Claude Messages API allows at most one state change per `download_id` in a single result, so the two entries cannot share one `state_changes` array on a `browser_state` block. When a download finishes during the browser toolset call that started it, the completion is reported with no prior `download_started`.

A slower download works differently. One result reports `download_started`, and the result of the call during which the file finishes reports `download_completed` with the same `download_id`, the identifier that you assigned to that download.